Which credential a Zoom Contact Center iOS integration needs depends on its use case. Scheduled callbacks and campaign/tag use cases call for an `apiKey`. Entry points for chat, video or ZVA call for an `entryId`. Where in-client app behavior is wanted, Zoom App credentials and the required scopes have to be checked in addition. This mapping appears under "Confirm Required Credentials", step 2 of the Contact Center iOS runbook in the partner-built Zoom plugin in anthropics/knowledge-work-plugins.